The `running` status holds for a Claude Managed Agents (beta) thread for as long as an MCP Task runs on it, and runtime accrues as a result. An MCP Task is an extended MCP call in a session with async tools. Its events match those of any other MCP tool call, with `agent.mcp_tool_result` arriving when the call ends. Before that point the agent has no view of the task's progress, even if the MCP server reports it.